A team leaving the deprecated Claude Opus 4.5 gets larger limits and a lower base rate by following Anthropic's recommendation. The older model charges $5 / $25 per million input / output tokens, holds 200K tokens of context and returns at most 64K tokens on the synchronous Messages API. The suggested destination charges $4 / $20, holds 1M tokens and returns up to 128K. That destination is Claude Opus 5.6, the current model in the Opus line.